**Decision guide: matching a PDF task to the pdf-viewer plugin**

Someone browsing the Claude plugin marketplace on claude.com for help with PDF files can compare the task at hand with what the pdf-viewer plugin's listing says it offers. According to that listing, pdf-viewer lets users read, annotate and interact with PDFs through an interactive viewer. The table pairs common tasks with the viewer features that the listing names.

| Task | Viewer feature named for pdf-viewer |
|---|---|
| Finding a term in a long report | Search |
| Moving around a document | Navigation |
| Marking up a draft | Annotations |
| Completing a PDF form | Form filling |
| Getting the text out of a PDF | Text extraction |

A task that appears in the left column matches one of the five advertised features. Consider a reader who has a PDF manual and wants to locate a passage, mark it and pull out its wording. Search, annotations and text extraction are the three listed features that correspond to those steps. A person who only has a PDF form to complete would look to form filling.

The second thing to check is the tool list, which for pdf-viewer has nine names. It opens with `list_pdfs`, `display_pdf` and `interact`, continues with `read_pdf_bytes`, `save_pdf` and `poll_pdf_commands`, and ends with `submit_page_data`, `submit_save_data` and `submit_viewer_state`. The marketplace page for pdf-viewer presents these nine tools by name alongside an "Add to Claude" link.